**Which users were moved to Sonnet 4.6 automatically**

Pro, Max and Team Premium plan users who were on Sonnet 4.5 in Anthropic's terminal-based coding tool were moved to Sonnet 4.6, and the move happened automatically rather than through a manual model choice. The release responsible for this Sonnet 4.5 to Sonnet 4.6 migration was Claude Code 2.1.69.